Anthropic's commercial terms address how customer content on Claude Team and Enterprise plans is treated: by default, it is not used to train Anthropic's models. This is relevant to a legal team on either plan that adds a playbook, a form agreement, or fallback clauses to a shared Claude project, which is a space holding reusable files and instructions.